A Claude Messages API request that needs web search together with the `response_inclusion` setting has to declare type `web_search_20260318`, since `web_search_20260209` lacks that field. For the other optional fields, both versions work: each accepts `user_location`, `max_uses`, `allowed_domains`, `blocked_domains`, `allowed_callers`, `cache_control`, `defer_loading` and `strict`. The dated version goes in `type` on the `tools` entry, while `name` stays `web_search` in both cases.

```json
{
  "type": "web_search_20260318",
  "name": "web_search",
  "response_inclusion": "full",
  "user_location": {"type": "approximate", "country": "FR"}
}
```